How an agentic research assistant can be designed when its builders take an unconventional route was the topic of one London session of Code with Claude. The talk dealt with system design: which components the assistant has and how work is divided among them. On claude.com it appears with the "ldn-ext" sessions, with a recording, under the title "Making agentic workflows trustworthy and verifiable with a custom DSL", where DSL abbreviates domain-specific language.